When a prompt has to be sized before it reaches Claude, a team running on Microsoft's platform can get an input token estimate without being confined to a short list of models. All models are covered, and the Messages API is the route to the feature. This capability is called token counting, and Microsoft Foundry is among the platforms that carry it with full model coverage.